The Claude Security plugin (beta) can read a team's code and draft a threat model for the team to review, which helps teams that don't yet have one. Anthropic's Michael Moore mentioned it on December 18, 2026 while recommending that each repository keep a threat model, updated in the same pull request as any change that affects it. An agent can compare each change against the model, flag a new entry point, data flow, dependency, or trust boundary that it doesn't cover, and draft the update for the author to approve.